Code Mode is an experimental Claude Code feature in which Claude combines related tool calls into one piece of JavaScript. Anthropic's changelog entry of November 23, 2026 says this approach suits jobs that need many tool calls, and it gives an edit repeated across files as the example. The feature stays off until a user turns it on.